**One of our Anthropic service accounts has a workspace membership marked `implicit` in Terraform. I assume that's a leftover I can remove like any other membership?**

No, implicit memberships cannot be removed. On the `anthropic_workspace_service_account` resource in the Anthropic Terraform provider (public beta), `implicit` is a read-only Boolean. It is true when the membership is the implicit default-workspace membership, which every service account has when no explicit membership exists. An implicit membership has the role `workspace_user`, one of the four roles that the resource's `workspace_role` argument accepts. Since the attribute is read-only, it reports what kind of membership you have and is not something you set in your configuration.